Citations on the Claude API can't be used in a request that also uses structured outputs. The restriction matters to non-promptable offerings, whose products enforce limits, because each feature backs one output guardrail. Citations check sentence replies against the builder's own content, while structured outputs have Claude return values that code looks up, such as product IDs. Any single request can use one of the two features, but not both.